Inbox-manager, a skill in Anthropic's Small Business plugin, tells Claude that every handoff gets a line in the digest, the summary of the inbox that the business owner reads. A handoff is the passing of an email to another skill in the plugin, such as a vendor bill sent to `ap-processor`. The skill's stated reason is that an item which disappears into another skill without being mentioned reads to the owner as a lost email, "and one of those undoes a week of trust."